Marta maintains her engineering department's collection of plugins in a folder on her laptop. Before she hooks it up to claude.ai, she wants a dry run that shows whether it would load, with nothing left behind if it is broken.

The Plugins API has an endpoint for this, Validate Plugin Marketplace Archive. She zips the marketplace directory and posts it to `/v1/organizations/plugin_marketplaces/validate_archive`. The endpoint checks whether the marketplace would synchronize into claude.ai, and it neither connects nor stores it.

```bash
curl https://api.anthropic.com/v1/organizations/plugin_marketplaces/validate_archive \
    -H 'Content-Type: multipart/form-data' \
    -H 'anthropic-version: 2026-10-21' \
    -H "Authorization: Bearer $ANTHROPIC_API_KEY" \
    -F 'archive=@/path/to/archive'
```

The key is an Admin API key with the `read:plugins` or `write:plugins` scope. The Plugins API serves Claude Enterprise organizations only, not Claude Platform (Claude Console) organizations or organizations with HIPAA readiness enabled.